High-severity vulnerabilities can remain open for days or weeks at large enterprises even though scanners may report thousands of findings each day. The delay comes after discovery, when someone has to judge which findings matter, locate the owner of each fix and work out the remediation steps. That requires slow, often inconsistent manual synthesis of data drawn from configuration databases, threat intelligence feeds, asset inventories, endpoint detection tools and the scanners themselves. This gap between finding and fixing is the challenge set out in the claude.com case study of Cogent, a security startup that uses Claude.